**TTFT and its relation to latency**

TTFT measures the time a model takes to generate its first token. It is one component of overall latency, not the whole of it, and it is particularly important for the responsiveness of interactive applications. The Claude Cookbook guide on retrieval augmented generation, published July 2, 2024, describes the metric this way in its evaluation set, which was written for Claude 3-era models.